The agent is the Claude Managed Agents (beta) concept that bundles five things: the model, the system prompt, the tools, the MCP servers and the skills. The location where a session runs is not among them, because that setting belongs to the environment. This Python SDK call creates an agent with a model, system prompt and tools:

```python
from anthropic import Anthropic

client = Anthropic()

agent = client.beta.agents.create(
    name="Coding Assistant",
    model="claude-opus-5-6",
    system="You are a helpful coding assistant. Write clean, well-documented code.",
    tools=[
        {
            "type": "agent_toolset_20260401",
            "configs": [
                {"name": "web_search", "enabled": False},
                {"name": "web_fetch", "enabled": False},
            ],
        },
    ],
)
```